### When one archive isn't the end of the triage

*Compromised MCP tunnel archived in Claude Enterprise. Can I move straight on, or is there a case where every tunnel needs a look first?*

Two cases require checking each tunnel before you continue:

1. An Owner's account could also be compromised. Secure that account first, then check.
2. A cluster or host could be exposed, and the tunnel's page showed "Use connect tokens for this tunnel" or a **Beta token**.

The second case has a version condition. If a tunnel you have to check runs a release before 3.0.0, ask your Anthropic account team for the check, and revoke no certificate until then. When neither case applies, go on to the next step.